An engineering director at a travel booking company is piecing together an overnight incident. Her questions are simple: when was the on-call engineer paged, did a person respond, and what happened if nobody did?

Anthropic's On-Call Kit (anthropics/oncall-kit) keeps this trail in the Ladder field of each paging-log entry, which Claude writes to `paging-log.md`. The field traces escalation along one of two paths. On the first, it records the time of the page and the time a human acknowledged it, as in the template's sample "paged 02:14 → acked 02:19 by a human". On the second, no acknowledgement (ack) arrives by the deadline, and the template continues:

```
no ack by {{02:29}} →
  escalated once to @{{group}} → terminal step taken: {{…}}
```

The escalation to the group happens once, and the entry then names the terminal step that was taken.